The comment-replies skill, included in the Saypage plugin for Claude, answers comments on the user's own Instagram posts. Its marketplace listing lays out the steps: the skill fetches the comments, skips the ones already answered and sorts the rest. The categories it sorts into include keyword requests, buyers, questions, conversation, criticism and praise.